Usage data and cost data follow different paths for an organization on Claude Models on Google Cloud (Anthropic managed). For cost, it turns to the Claude Console's Cost page or the beta Usage and Cost Analytics API, as the legacy cost endpoint is unavailable. For usage, it can call the legacy Usage and Cost API's usage endpoint via the organization-level base URL, using Google Cloud credentials instead of an Admin API key. Among predefined IAM roles, only `roles/claude.admin` permits that request.